`/privacy-legal:customize`, the profile-editing skill of the privacy-legal plugin in Anthropic's claude-for-legal repository, gives Claude a fixed sequence for each change to a privacy practice profile. Claude is to show the current value, ask for the new value, explain what changes downstream, confirm, and then write the change to the config. One of the skill's guardrails adds: "One change at a time. Don't re-ask the whole interview." The interview meant is the plugin's cold-start setup.